**Q: I'm implementing an MCP server over HTTP and need to reject requests whose headers disagree with the body. What exactly should the JSON I send back look like?**

Send a `HeaderMismatchError`. In Model Context Protocol (MCP) 2026-07-28, this is a full JSON-RPC error response made of `jsonrpc` set to `"2.0"`, an optional `id`, and an `error` object whose `code` is `-32020`:

```json
{
  "jsonrpc": "2.0",
  "id": 1,
  "error": {
    "code": -32020,
    "message": "Header mismatch: Mcp-Name header value 'foo' does not match body value 'bar'"
  }
}
```

The `id` is a `RequestId`, meaning a string or a number. The `error` member is a standard MCP `Error`, so `message` is required and `data` is optional. The same response shape applies when required headers are missing or malformed, and the HTTP status code MUST be `400 Bad Request`.